**A conversation about 24 Agent Skills and one Claude API request**

**Developer:** The sales role has 24 Agent Skills, each a small folder of instructions for one workflow. I want to attach all of them to every Claude API request.

**Architect:** A single request supports at most 20 Skills, so 24 won't fit.

**Developer:** Then I'll drop four and send the other 20.

**Architect:** That meets the limit, but recall is a separate issue. The name and description of each loaded Skill compete for attention in the system prompt. When too many are active, Claude might fail to select the right one or miss a relevant one entirely.

**Developer:** How many is too many?

**Architect:** You measure it. Run your evaluation suite each time you add a Skill, watch recall accuracy, and stop when performance degrades.

**Developer:** The role still needs all 24 workflows.

**Architect:** There are two ways to cover them. You can route requests to different Skill sets according to task type, or you can consolidate narrow Skills into broader ones.

**Developer:** So we should have built broad Skills from the beginning?

**Architect:** No, narrow and workflow-specific is the recommended start, and merging comes later as patterns emerge. `formatting-sales-reports`, `querying-pipeline-data`, and `updating-crm-records` could become one Skill named `sales-operations`.

**Developer:** I can merge those today.

**Architect:** You can draft it today. The merge goes ahead only when evaluations of `sales-operations` confirm performance equivalent to the three Skills it replaces.